**Worked example: a worker for an agent with occasional sessions**

A team runs a Claude Managed Agents agent that uses custom tools and starts only a few sessions a day. They want its tool calls to run in self-hosted sandboxes, and their services are written in TypeScript.

*Step 1: availability.* The team calls the Claude API. Self-hosted workers are in beta there, as they are on Claude Platform on AWS, under the beta header `managed-agents-2026-04-01`.

*Step 2: claiming work.* A worker is the process that claims sessions from the queue. With so few sessions, a continuous poller would be idle most of the day. The team chooses a webhook-triggered worker, a handler that wakes when `session.status_run_started` fires and then starts polling. The price of this choice is an endpoint: Anthropic has to be able to reach their webhook.

*Step 3: CLI or SDK.* The `ant` CLI worker can do always-on polling and sandbox per session, but it supports neither webhook triggering nor custom tools. The team needs both, so they use the TypeScript SDK worker. The Python and Go SDK workers cover the same capabilities.

*Step 4: what happens to finished sessions.* A session is a stateful resource, and its transcript stays stored until someone deletes it. Managed Agents is not eligible for zero data retention (ZDR), with one exception, self-hosted Managed Agents under Legacy ZDR.

*Result.* The deployment is a TypeScript SDK worker behind a reachable webhook endpoint, with transcripts that remain until the team removes them.